Testing, and not arithmetic, picks the right thinking depth after a move from extended thinking to adaptive thinking on Claude 4.6 or later or Claude Mythos Preview. A lookup table that maps large `budget_tokens` values to high levels and small values to low ones is the approach to avoid. Take Anthropic's recommended level as the starting point, run your own evaluation set at several levels, and compare the outcomes. The level you settle on goes into the Claude API request as `output_config.effort`.